A ticket-sales company runs a nightly Go job that has an agent produce a sales summary for each venue. For every venue the job makes two requests, one to open the run and one to say what the finished summary must contain. The developer would like to collapse these into one.

Claude Managed Agents (beta) allows the outcome, meaning the description of the end result plus its grading rubric, to be defined in the session create request itself. Pass a single `user.define_outcome` event in `initial_events`, and that one call creates the session and starts work toward the outcome.

The field's spelling depends on the SDK language. Go and C# use `InitialEvents`, while Java and PHP use `initialEvents`. The Go job therefore fills `InitialEvents` with one event of this shape:

```json
{
  "type": "user.define_outcome",
  "description": "Build a venue sales summary in .xlsx",
  "rubric": { "type": "file", "file_id": "file_01..." },
  "max_iterations": 5
}
```